**Q: Any known gaps in how the Claude Tag gateway sample handles signing keys?**

The README of anthropics/claude-tag-wif-gateway-sample lists two, both deliberately accepted and both to be reviewed against your own requirements before production use.

First, the key-set URL named by the issuer's discovery document is fetched wherever it points, on any HTTPS host. It is not pinned to the issuer's own host.

Second, an issuer emptying its published key set does not take effect at once. Keys the gateway fetched earlier keep verifying tokens until they reach the key age limit (`MAX_KEY_AGE_SECONDS`, one hour after the last successful fetch). From then on, that issuer's tokens get 503 until it publishes a usable key.